Researchers who need to create scientific figures and diagrams, or who want AI for biology in histopathology and drug discovery, have two matching MCP servers in Anthropic's bio-research plugin: a scientific illustration tool and an AI research platform. During the connection check that the plugin's `start` skill asks Claude to perform, both are reported under the group name "Visualization & AI".